**What kinds of almost-right tool calls should I expect from Claude Sonnet 5.5 in production? I'm writing test cases for our dispatcher.**

Cover two cases. Claude Sonnet 5.5 occasionally calls a declared tool by a name that differs only in letter case, such as `bash` when you declared `Bash`. It can also pass a known parameter under a slightly different name.

In both tests, the harness (your code that executes tool calls) shouldn't treat the call as a fatal error. One valid outcome is accepting the call when the match is unambiguous, even with the wrong case. The other is returning a `tool_result` with `is_error: true` that states the exact expected name, which the model usually acts on in its next turn.